`CLAUDE_AUTOCOMPACT_PCT_OVERRIDE` had its reach narrowed in Claude Code 2.1.323, for Anthropic-hosted cloud sessions. In those sessions it stopped applying to auto-memory extraction, and in some of them it also stopped applying to the `/btw` command. The main conversation still follows it. The change is stated for cloud sessions that Anthropic hosts, and the `/btw` part holds only for some sessions.